**How are the error classes in `@anthropic-ai/sdk` related?**

*I'm about to write a chain of `instanceof` checks for the Anthropic TypeScript SDK and need to know what inherits from what.*

`AnthropicError` is the parent class of `Anthropic.APIError`. The subclasses of `APIError` are what the SDK throws when it can't connect to the Claude API, or when the API answers with a 4xx or 5xx error response. Among the connection errors, `APIConnectionTimeoutError` is a subclass of `APIConnectionError`.

That inheritance decides the order of your checks, because a test for a parent class also matches its children. Put `APIConnectionTimeoutError` ahead of `APIConnectionError`, and `APIError` ahead of `AnthropicError`, or the broader branch will take errors meant for the narrower one.